**Which pixels does a coordinate refer to?**

That depends on the tool that issued the call. If the call is a desktop action, the numbers are desktop screenshot pixels and belong to the computer use tool. If it is an action within a webpage, they are viewport pixels. An application on the Claude API can receive both kinds, since one `tools` array may combine custom tools, other Anthropic-provided tools, a computer use tool version that the model accepts, and the independent browser use tool, declared as `browser_toolset_20260801`.